Unattended `claude -p` runs in Felix's release pipeline keep skipping file edits. He passes neither `--permission-prompt-tool` nor `--permission-prompts none`, and searching his OpenTelemetry backend for `claude_code.safety_event` records about those edits returns nothing.

In such a run, Claude Code refuses a call when nobody can answer a prompt with no category, meaning a prompt whose check no safety event `category` value names. These refusals produce no safety event. Felix finds them by looking for `tool_decision` events that report `"reject"` with `source` `"config"` and have no safety event sharing their `tool_use_id`, the call's ID.

The comparison applies only to sessions still sending safety events. That means Claude Code v2.1.307 through v2.1.311, before a session's next feature-flag refresh or on platforms such as Microsoft Foundry that don't fetch feature flags. Version 2.1.312 and later send no safety events.